**Q: `claude mcp xaa` stopped working after I updated. What replaced it?**

Normal OAuth sign-in through `/mcp`. Claude Code 2.1.352 removed the experimental `CLAUDE_CODE_ENABLE_XAA` sign-in for MCP servers. The removal covers all of its pieces:

- the `claude mcp xaa` command
- the `--xaa` flag
- `oauth.xaa`
- `xaaIdp`

MCP servers that relied on this experimental sign-in now use normal OAuth sign-in. Open `/mcp` in Claude Code and sign in to the server there. If scripts or configuration files of yours still refer to `CLAUDE_CODE_ENABLE_XAA` or any of the four items listed, they refer to a feature that is gone as of 2.1.352.